**Prefix check and prompt caching: one key difference**

The prefix check and prompt caching are similar, and both react when earlier content in a Claude API request changes. They part ways in the consequence. For prompt caching, a change means only that the cache is missed. For the prefix check, which runs when thinking blocks are sent back to a model with preserved thinking, a change to `system`, `tools`, or an earlier message makes the thinking that follows it invalid.